**How to tell whether Legacy ZDR has reached the staff org**

*The Verification Portal said ZDR would be copied to the internal org we created for Enterprise Frontier Safeguards. How do I know it's done?*

Check the Claude Console. Switch to your internal organization (the one for staff use of Claude, created for Enterprise Frontier Safeguards, which is in beta) and reload its Data retention page at https://platform.claude.com/data-controls/retention. Look under **Policy for new workspaces**. Once Legacy zero data retention is on, **Legacy ZDR** appears there in place of **Anthropic managed**. Seeing **Anthropic managed** means it isn't on yet. If it doesn't turn on, ask your Anthropic account team.